A data analyst bound the plain letter Q to close selection lists in Claude Code. Now Claude has asked her a question, none of the options fit, and she wants to write "quarterly totals" as her own answer. She worries that the first letter will dismiss the question. Her `~/.claude/keybindings.json` contains:

```json
{
  "bindings": [
    {
      "context": "Select",
      "bindings": {
        "q": "select:cancel"
      }
    }
  ]
}
```

She can type normally. The `Other` answer to a question is a text field inside a dialog. While a text field in a dialog or panel has focus, a printable key pressed without Ctrl, Alt or Cmd goes to the field, and Claude Code does not match it against bindings. This covers bare letters, digits and Space. The exception is the second keystroke of a chord (a sequence of keystrokes) already in progress, which still runs its binding.